**One executable for client and gateway server**

To stand up a self-hosted gateway for Claude Code, an operator uses the executable that already runs Claude Code on a laptop. The `claude` binary contains the server, so on a machine with Claude Code v2.1.195 or later (the minimum for developer machines too), pointing it at a YAML file starts the service:

```bash
claude gateway --config gateway.yaml
```

The server started by this command is Claude apps gateway.